Picture a development environment for Claude Managed Agents (beta) that runs in the cloud with limited networking yet allows package managers and MCP servers. In Java, the two permissions go on `BetaLimitedNetworkParams`, that object goes into `BetaCloudConfigParams`, and the cloud config goes into `EnvironmentCreateParams` next to the name.

```java
var environment = client.beta().environments().create(EnvironmentCreateParams.builder()
    .name("my-dev-env")
    .config(BetaCloudConfigParams.builder()
        .networking(BetaLimitedNetworkParams.builder()
            .allowPackageManagers(true)
            .allowMcpServers(true)
            .build())
        .build())
    .build());
```

The Anthropic Java SDK method that receives the assembled parameters is `client.beta().environments().create`.